`/v1/environments` is the base path for environments, the resources that sessions reference in Claude Managed Agents (beta). On the base path, `POST` creates an environment and `GET` lists environments. With an environment ID appended, `GET` returns its details and `POST` updates it. Each request needs `anthropic-beta: managed-agents-2026-04-01`, which the SDKs add for `client.beta.environments` calls.

```http
POST /v1/environments
GET  /v1/environments
GET  /v1/environments/{environment_id}
POST /v1/environments/{environment_id}
```